**Q: My session on our company's self-hosted Claude Code environment failed with `couldn't be found in the remote repository`. Can I just retry?**

Retrying fails the same way until the missing branch is fixed. Search your git host for exactly the branch name in the message. If it was never pushed, push it. If it was deleted after a merge, restore it from its pull request. Then send the session a new message, or start a new session from a branch that has been pushed.

The same checks apply to `couldn't find remote ref`, and to the wording used before v2.1.314, which said the branch `no longer exists on the remote`. If the branch exists and you don't administer the runner, send its administrator the full message. Self-hosted environments are in public beta on Team and Enterprise plans.